# Decision guide: when a Claude computer use agent underperforms

These branches draw on Anthropic's May 13, 2026 guide to computer and browser use, whose recommendations apply to the Claude 4.6 family (Opus 4.6, Sonnet 4.6, Haiku 4.5) and Claude Opus 4.7.

**A run failed and the cause is unclear.** Start the reference implementation's trajectory viewer with `streamlit run viewer/app.py`. It loads a recorded trajectory and shows screenshots, thinking, tool calls, and usage for each step, revealing what the model actually saw and decided.

**The model issues single actions where a batch would fit.** Anthropic reported that on long sessions the executor (the model running the loop) can forget which tools it has or should prefer, and that a batch reminder and an advisor reminder helped in testing, as experimental techniques. If `computer_batch` or `browser_batch`, which run several sub-actions in one call, is exposed alongside the standard tools, add a system-level nudge after the next tool result: "Remember you can use computer_batch to combine sequential actions in a single tool call when they don't depend on intermediate screenshots." It steers toward batching without dictating the moment.

**The system prompt is long or cache breakpoints are precisely placed.** Weigh a nudge's lift against the added invalidation risk. Each is a light context injection, not a system-prompt rewrite, costing a few tens of input tokens per append.

**Claude occasionally gets a workflow wrong, or cannot finish it from text alone.** Anthropic says a recorded demonstration helps in both cases, is straightforward to implement, and suits browser and desktop environments. Record a person's screenshots, actions, and optional voice narration, then replay them as context. Claude in Chrome calls this "Teach Mode".